Custom `instructions` for on-demand compaction (Claude API beta `compact-2026-09-04`) take the place of the server's summarization prompt in full; they are not added to it. Whoever writes them has to include the request for text only and no tool call. If the `instructions` value is blank, the API treats it as absent, which leaves the server's prompt in use.